A running club's training log greets one member as a stranger every few months. She changes the address on her Claude account, logs in through Claude, and the back end, which searches the members table by email, finds nobody.

Sign in with Claude gives the back end a better key: the `sub` claim in the ID token, the signed token that Anthropic returns at the end of the flow. After validating that token, the back end looks up the account by `sub` and leaves the email address out of this first lookup. `sub` stays the same each time a person signs in to one OAuth app. When a member record already holds that value, the club's server starts its own session for her.

Signing in with Claude is a Beta Service, so its endpoints, parameters, and behavior can change during the beta.